# Questions and answers: what links one Claude Messages API request to the next?

Multi-turn conversations on `POST /v1/messages` are stateless: the caller resends earlier turns in `messages`. A few optional parameters still relate a request to earlier ones.

**Can several requests share a container?**
Yes. The `container` parameter is an identifier for reuse across requests. Pass it as a plain string, or as an object whose optional `id` holds the container id and whose optional `skills` array lists up to 20 skills to load.

**Must the prompt cache marker be placed by hand on every turn?**
No. A `cache_control` parameter at the top level of the body makes the API apply the marker to whichever cacheable block comes last in that request.

**How can a client learn why the cache prefix was not reused?**
It sets `diagnostics.previous_message_id` to the `msg_...` ID of its own previous `/v1/messages` response. The field allows 256 characters. After comparing the prompt fingerprints of both requests, the server returns `diagnostics.cache_miss_reason` when reuse failed.

**What goes in that field on the opening turn?**
Send `null`, which opts in to diagnostics although no earlier message exists for comparison.

**Does hiding thinking content break continuity between turns?**
With the `enabled` or `adaptive` thinking type, `thinking.display` set to `"omitted"` redacts the content but returns a signature for multi-turn continuity. The value `"summarized"` returns thinking normally, and the default depends on the model.

```json
{
  "container": "YOUR_CONTAINER_ID",
  "diagnostics": {"previous_message_id": null}
}
```

`YOUR_CONTAINER_ID` is a placeholder for a real container id.